# Admin questions: Research and guided setup in Claude Desktop on 3P

Two features of Unified Claude, the combined tab for chats and tasks in Claude Desktop on third-party platforms (3P), send requests to your inference provider in ways worth planning for.

**What is Research, and how many requests does it use?**
In Claude Desktop 20.24353.0 or later, a user can turn on **Research** in the message box's **+** menu. Claude searches the web and the user's connectors, then writes a report with sources. A single such message can take dozens of requests to your inference provider, and they count toward the user's token limit.

**Which key turns Research off?**
Research has no configuration key of its own. Its reach follows from web search and connectors.

**What happens without web search?**
If you turn off web search, or your provider has none and you configure none, Research searches only the user's connectors. A user in that situation who has no connector isn't offered **Research** in the menu.

**Does onboarding use the inference provider?**
The guided setup does. After the first-start question about the user's work, Claude can begin this setup as a new user's first task, provided the user has a connector, plugin, or plugin marketplace from your configuration. It presents the plugins and connectors that your organization set up and sends requests as any other task does.

**Can I skip it?**
Set `disableFeatureDiscovery` to `true` in Claude Desktop 20.10192.0 or later. The question and the guided setup are skipped, and announcements of new features are hidden too. Users can still enter `/setup-claude` to run the setup themselves.